**Q: Which kinds of Jobber records have a "get" tool in the Jobber plugin for Claude? I need the exact tool names.**

Seven record types have one. The Jobber plugin's Claude marketplace listing names these get tools:

- `get_client`
- `get_invoice`
- `get_job`
- `get_property`
- `get_quote`
- `get_request`
- `get_visit`

Each name uses the singular form of the record type, so the set covers clients, invoices, jobs, properties, quotes, requests, and visits. These seven make up one of four groups among the plugin's 20 listed tools. The other groups are seven search tools covering the same record types, three create tools, and three update tools.